**A 503 that should not be retried**

Owen's deployment script at a Claude Enterprise company retries every server error automatically. One night an upload returned a 503, the retry came back saying the name was taken, and the package was still unusable in claude.ai the next morning.

Create Plugin in the Claude Plugins API (`POST /v1/organizations/plugins`) needs special handling here. A 503 with `error_code` `registration_pending` means the Plugin and its version were stored, with their IDs in `details`, but are not yet usable in claude.ai. Repeating the create returns `plugin_name_taken`.

The fix is to create a version on the stored Plugin, which completes it. Owen changes his script to check `error_code` before retrying: on `registration_pending` it reads the Plugin ID from `details` and creates a version instead.

Claude Console organizations and those with HIPAA readiness enabled cannot use this API.